**I spotted email addresses in our Claude Code telemetry. Does that mean Anthropic receives them through this export too?**

It doesn't. When Claude Code is authenticated via OAuth, it includes `user.email` among its OpenTelemetry attributes, which explains what you see. The attribute is sent only to the OTel endpoint that you configure, and never to Anthropic. OTel is short for OpenTelemetry, the standard that Claude Code uses to export metrics and events to your own backend. If your organization would rather not keep the addresses in that data, work with your telemetry backend to filter or redact the `user.email` field.